**Force-moving a plugin release tag in Claude Code**

A release tag for a Claude Code plugin has the form `<plugin-name>--v<version>`, for example `secrets-vault--v2.1.0`, and version constraints from other plugins resolve against it. Force-moving the tag means pointing the same tag name at a different commit. After a maintainer does that, the next install fetches the content of the commit that the tag now points to. Claude Code does not reuse the stale cached copy from the earlier commit.